Most steps of a real-time market-research agent hit the cache, but now and then one step misses. The misses follow the steps where a single turn adds dozens of separate content blocks. Oddly, steps with thirty parallel tool calls are fine.

The explanation is the 20-block lookback window in Claude API prompt caching. When one turn appends more than 20 positions, the lookback can miss the previous cache entry. Positions are not always the same as blocks: a run of consecutive `tool_use` blocks collapses to one position, and a run of `tool_result` blocks collapses to one position too. Thirty back-to-back tool calls therefore count once.

Automatic caching, the top-level `cache_control` field, places just one breakpoint, on the last cacheable block, so it is the wrong tool for such turns. Use explicit breakpoints by adding `"cache_control": {"type": "ephemeral"}` to content blocks, within the limit of 4 breakpoints per request.